**Minutes: architecture review of the gardening-advice agent, February 20, 2026**

**Item 1: model.** The group considered Claude Sonnet 4.6, which Anthropic had released three days earlier, on February 17, 2026, as its latest balanced model for everyday tasks. Its improved agentic search performance at lower token consumption suited an agent that looks up plant information. It supported extended thinking, and its 1M token context window was in beta at release. *Decision:* adopt it.

**Item 2: large tool catalog.** The agent has many supplier and weather tools. One member proposed the tool search tool, which lets Claude discover and load tools on demand from large catalogs. Another proposed programmatic tool calling, in which Claude calls tools from within code execution to cut latency and token usage in multi-tool workflows. Both had launched in beta on November 24, 2025, and neither required a beta header as of February 17, 2026. *Decision:* prototype both, since they solve different problems.

**Item 3: web results.** The February 17 release gave web search and web fetch dynamic filtering, which runs code execution over results before they enter the context window, for better performance and lower token cost. Finance asked about charges. API code execution became free when used with web search or web fetch; standalone usage is priced separately. *Action:* track any standalone use.

**Item 4: header cleanup.** As of February 17, 2026, the web search, web fetch, code execution and memory tools, along with tool use examples, needed no beta header. Fine-grained tool streaming had lost its header requirement earlier, on February 5, 2026, on every model and platform. *Action:* remove those headers from the request builder.